**Adding up what Claude costs in meetings**

Ingrid, who manages budgets for a nonprofit on Claude Enterprise, wants one figure for Claude's work in meetings and assumes a single product line holds it. The spend can sit in several places.

In the legacy report `GET /v1/organizations/analytics/user_cost_report` (scope `read:analytics`), the `product` value `claude_meetings` is work that Claude Meetings runs for the organization rather than for a user account. Some of that work is reported under `claude_code` instead, including work from before the organization's reports began to show `claude_meetings`. Other Claude Meetings usage, such as Claude using a member's connectors in a meeting, is reported as that member's own usage and not under `claude_meetings`.

The per-user report includes only cost attributed to a user account, so Ingrid calls `GET /v1/organizations/analytics/cost_report` with `group_by[]=product` to see all cost by product. New integrations should use `GET /v1/organizations/analytics/cost`.